`"summarized"`, as a thinking `display` value in the Claude API, returns a digest of Claude's thinking in place of the raw thinking. The digest lands in the `thinking` field of the thinking block and preserves the key ideas. Its author is a separate model, and the model that performed the reasoning is never given it. Token accounting ignores the digest's size: the output token count reflects the full thinking, however brief the visible summary is.